Amara is running an internal training afternoon on building agents. She started assembling a spreadsheet of businesses for attendees to research, then realized how long preparing that material would take.

The guided demo in Anthropic's Agent SDK workshop (`anthropics/agent-sdk-workshop`, folder `01-guided-demo`) already includes fictional company data for its briefing task. The data sits in `mock_data/*.json`, and learners do not edit it. Three companies are available:

- Tinplate Merchant Systems is a mid-market fintech with high growth that is not yet profitable.
- Bucklefern Commerce Holdings is a mature public company whose growth is slowing.
- Ironvane Freight Systems makes supply chain software and had a recent leadership change.

Amara's attendees can run `./workshop demo` from the repository root and change only `config.py`.